# Glossary: terms for estimated thinking token counts (beta)

These entries cover the Claude API's beta feature for reporting, in a streamed response, how much Claude has thought.

**`thinking_delta` event.** A delta, carried inside a `content_block_delta` event, that streams part of a thinking block. Its `thinking` string can hold text or be empty.

**`thinking-token-count-2026-05-13`.** The beta header that turns on the estimates. When a streaming request includes it, `thinking_delta` events gain an `estimated_tokens` field:

```sse
event: content_block_delta
data: {"type":"content_block_delta","index":0,"delta":{"type":"thinking_delta","thinking":"","estimated_tokens":150}}
```

**`estimated_tokens`.** The approximate number of reasoning tokens produced since the previous estimate. The `150` above covers one interval and says nothing about earlier ones. An event that has no estimate to report sets the field to `null`.

**Running total.** The sum that the client keeps for itself by adding each non-null `estimated_tokens` value as it arrives. Values of 150, `null` and 90 give a running total of 240. A client that overwrites its counter with the newest value would show 90, which is wrong.

**`usage`.** The part of the response that reports billed tokens. The running total is an approximation for showing progress, so cost figures come from `usage` and never from the summed estimates.

**`redacted_thinking` block.** A block that the API can return when part of the reasoning is redacted for safety. It holds encrypted data and has no text field, and it arrives whole in `content_block_start`. With the beta header on, `thinking_delta` events that carry estimates can still follow inside such a block. A parser that builds blocks from the stream by hand has to accept those events without trying to append to a `thinking` string that the block lacks.